**Annotated listing: the values you hand to the Anthropic Ruby SDK**

The script below builds four kinds of input for the Claude API. The numbered notes explain each choice.

```ruby
require "pathname"
anthropic = Anthropic::Client.new

# (1)
first = anthropic.files.upload(file: Pathname("/path/to/file"))
puts(first.id)

# (2)
part = Anthropic::FilePart.new(File.read("/path/to/file"), filename: "/path/to/file", content_type: "...")
second = anthropic.files.upload(file: part)

# (3)
params = Anthropic::MessageCreateParams.new(
  max_tokens: 1024,
  messages: [Anthropic::MessageParam.new(role: "user", content: "Hello, Claude")],
  model: Anthropic::Model::CLAUDE_OPUS_5_6
)
message = anthropic.messages.create(**params)

# (4)
puts(Anthropic::MessageCreateParams::ServiceTier::AUTO)

# (5)
puts(message.to_yaml)
```

1. A `Pathname` is the input to pick for sending the file's name, for keeping a large file from being paged into memory, or for both reasons.
2. `Anthropic::FilePart` puts the name, the content type, or both under your control. Replace `"..."` with the content type that you want.
3. Parameter classes make the request typesafe under Sorbet, the Ruby type checker for which the SDK ships comprehensive RBI definitions. The `**` splat passes the full object. Plain hashes would run too, without type safety.
4. This line outputs the value of `:auto`. The constant is a "tagged symbol", a primitive at runtime, because a library that doesn't depend on `sorbet-runtime` can't provide `T::Enum` instances. `T.reveal_type` shows it as `T.all(Anthropic::MessageCreateParams::ServiceTier, Symbol)`.
5. Both `params` and `message` inherit from `Anthropic::Internal::Type::BaseModel`, as every parameter and response object does. Alongside `#to_yaml` come `#to_h`, `#deep_to_h` and `#to_json`, pretty-printing for instances and classes, and an `==` that is true for responses holding the same values.